Once `supplier: oauth_exchange` is in place with its `assertion` and `exchange` blocks, a self-hosted Claude Managed Agents server has further options for the model gateway and for the short-lived tokens sent to it. The Configuration reference lists them in a table of model gateway settings and a table of short-lived token settings. Examples of what those tables cover are `ca_file` and `renew_before`.